**How does the MCP tunnel setup component know I want a new token instead of the one it already has?**

It goes by an integer. The `setup` service's command in `docker-compose.yaml` carries a `--token-version` argument, and incrementing it is what requests a rotation. Going from `--token-version=1` to `--token-version=2` is a typical step. Leave the number alone and the setup binary refuses to rotate.

After the edit, export your Workload Identity Federation identifiers and a freshly minted OIDC JWT, then re-run the component with `docker compose run --rm setup` from inside `mcp-tunnel/`. All of this belongs to the programmatic access flow of MCP tunnels on Claude Platform (research preview) on Docker Compose. Manual installs use **Rotate token** in the Claude Console instead.